`storage_not_ready`, paired with HTTP status 503, can come back from the Messages API on Claude Platform while you confirm customer-owned storage for a workspace. That storage option belongs to Enterprise Frontier Safeguards (EFS, in beta) and keeps Sealed Safety Data in a bucket in your own cloud account. The handling is brief: give it a minute, then send the test request to the workspace once more.